Before approving a change, the cloud admin at a sports-statistics site asks the developer a simple question: if we connect this account to Anthropic, what do they get to see? The developer needs a precise answer for each cloud that the site runs on.

Linking a cloud account in Anthropic's Verification Portal involves a verification setup, and the access that it grants differs by provider:

- **AWS:** a role named `AnthropicVerification`. Its only permission is to read its own definition.
- **Google Cloud:** read-only access to the project's basic details and to its IAM policy.
- **Microsoft Azure:** the Reader role on the subscription. It can view the subscription's resources and settings, plus some data such as logs.

The developer adds that the access can be removed at any time, using "How to revoke" on the account's page in the portal, and that the account stays linked afterward.